To pull a summary cleanly out of a reply from `claude-sonnet-5-5`, code needs a known starting point and a known end. An instruction in the prompt supplies the start: Claude is told to wrap the whole summary in `<summary></summary>` tags, so anything before the opening tag can be stripped. The end comes from a request argument in the Anthropic Python SDK, which halts generation at the closing tag:

```python
stop_sequences=["</summary>"]
```

The Claude Cookbook guide "Summarization with Claude" describes this as the use of XML tags and stop sequences, and it reuses the combination throughout.